One process in a restaurant-menu translation service must serve both staging and production traffic, each in its own workspace on Claude Platform on AWS. The developer's hack rewrites environment variables just before each client is built.

The beta SDK client (`AnthropicAWS` in Python) reads `AWS_REGION` and `ANTHROPIC_AWS_WORKSPACE_ID` from the environment, and either can be overridden at creation:

```python
import os
from anthropic import AnthropicAWS

staging = AnthropicAWS(
    aws_region="us-west-2",
    workspace_id=os.environ["STAGING_WORKSPACE"],
)
```

Here `STAGING_WORKSPACE` is the app's own variable. The names by SDK language are:

| Language | Region | Workspace |
| --- | --- | --- |
| Python | `aws_region` | `workspace_id` |
| TypeScript, PHP | `awsRegion` | `workspaceId` |
| Go | `AWSRegion` | `WorkspaceID` |
| Java | `.region()` | `.workspaceId()` |
| C# | `AwsClientOptions.AwsRegion` | `AwsClientOptions.WorkspaceId` |
| Rust | `.region()` | `.workspace_id()` |

The client fails with an error when it cannot find the workspace ID, or when it needs a region and cannot find one.